**Q: I figured a resumed Claude Agent SDK session would notice new files in the repo on its own. Do I need to say anything about that in the follow-up prompt?**

Yes. A resumed agent can answer from the files it read in the earlier run and never notice a new one. For that reason, the Claude Cookbook's scheduled repository reviewer recipe (Python) makes listing the repository's files again the first instruction of its follow-up prompt. The follow-up run also switches to the follow-up schema and passes the first run's `session_id` as the `resume` option:

```python
second = await run_review(
    repo=REPO_DIR,
    label="run-2",
    prompt=FOLLOW_UP_PROMPT,
    schema=FOLLOW_UP_REVIEW_SCHEMA,
    max_turns=FOLLOW_UP_MAX_TURNS,
    resume_session_id=first.session_id,
)
```

The recipe's `run_review` runner hands `resume_session_id` to the options as `resume=resume_session_id`.